# Troubleshooting: missing methods and wrong paths in Managed Agents Rust code

These entries cover the beta Managed Agents calls of the Anthropic Rust SDK, all reached through `client.beta()`.

**Symptom: `sessions().resources()` has no `create`.**
The method that attaches a resource to a session is named `add`. Call `client.beta().sessions().resources().add(ResourceAddParams)`, which sends `POST /v1/sessions/{session_id}/resources` and returns `BetaManagedAgentsFileResource` when awaited. The accessor's remaining methods are `retrieve`, `update`, `list` and `delete`.

**Symptom: `threads().events()` has no `send`.**
`client.beta().sessions().threads().events()` only reads the events of one thread. It has two methods: `list(EventListParams)`, which calls `GET /v1/sessions/{session_id}/threads/{thread_id}/events` and returns `Page<BetaManagedAgentsSessionEvent>`, and `stream(EventStreamParams)`, which returns `EventStream<BetaManagedAgentsStreamSessionThreadEvents>`. A `send(EventSendParams)` method exists at the session level, on `client.beta().sessions().events()`.

**Symptom: a test route for the thread stream never matches.**
Check whether the route ends in `/events/stream`. The thread-level `stream` calls `GET /v1/sessions/{session_id}/threads/{thread_id}/stream`, with `/stream` directly after the thread ID. The session-level stream is the one that uses the longer ending, at `GET /v1/sessions/{session_id}/events/stream`.

**Symptom: `deployments()` has no way to read past runs.**
Deployment runs have a separate accessor, `client.beta().deployment_runs()`. Use `retrieve(DeploymentRunRetrieveParams)` for one run. It calls `GET /v1/deployment_runs/{deployment_run_id}` and returns `BetaManagedAgentsDeploymentRun`. Use `list(DeploymentRunListParams)` for the collection. It calls `GET /v1/deployment_runs` and returns `Page<BetaManagedAgentsDeploymentRun>`. Neither path contains a deployment ID.